A developer whose Zoom Windows Meeting SDK version is not v6.7.2.26830 may face a different set of required methods than the ones documented for that release. To verify what the installed version needs, the developer can search the SDK headers directly:

```bash
grep "= 0" SDK/x64/h/*.h
```

This advice comes from `zoom-meeting-sdk-windows`, a skill in the partner-built Zoom plugin within Anthropic's knowledge-work-plugins repository, whose documents were written against v6.7.2.26830.